**The ceiling entry in the binder-gauntlet control panel**

Besides positive and negative controls, the reference panel for the human PD-L1 sample in binder-gauntlet (GitHub repository anthropics/life-sciences) has a row with the role "ceiling, different target". This control involves a target other than PD-L1. The sequences are barstar with barnase, and they are cut from both chains of Protein Data Bank entry 1BRS, one of the public files that the sample fetches into `controls/`.